Lena builds a Windows dashboard for a language school's online lessons. The teacher wants public comments, one-to-one notes and messages to people still waiting to be let in shown under different labels.

The Windows chat example in the Zoom plugin for Claude (anthropics/knowledge-work-plugins) sorts incoming Zoom Meeting SDK chat messages by their `SDKChatMessageType`, read from the message object `chatMsg` with `GetChatMessageType()`. It handles three values. `SDKChatMessageType_To_All` means the message was sent to everyone, `SDKChatMessageType_To_Individual` marks a private message, and `SDKChatMessageType_To_WaitingRoomUsers` marks one sent to the waiting room. A switch inside the new-message callback, `onChatMsgNotification`, prints the label:

```cpp
SDKChatMessageType msgType = chatMsg->GetChatMessageType();
switch (msgType) {
    case SDKChatMessageType_To_All:
        std::cout << "  (sent to everyone)" << std::endl;
        break;
    case SDKChatMessageType_To_Individual:
        std::cout << "  (private message)" << std::endl;
        break;
    case SDKChatMessageType_To_WaitingRoomUsers:
        std::cout << "  (to waiting room)" << std::endl;
        break;
}
```